Disconnecting a Slack workspace in claude.ai, adding a channel through claude.ai's administrative settings, and removing a channel there are three manual actions that one organization setting refuses. That setting is Claude Tag read-only mode, and it rejects these attempts from any person while it is on. It accompanies the Claude Tag API, which has beta status and serves Claude Enterprise organizations only.